The team behind a network-equipment help desk would like its Claude chatbot to run on a more advanced model for difficult router troubleshooting. They have held back because that model has a higher base latency, and their chat window shows nothing until a reply is complete.

Streaming can change that trade-off. It shows the answer progressively, and this gradual display softens the effect of longer processing times on the person waiting. In some cases that makes it practical for a Claude chatbot to use a more advanced model despite its higher base latency.

The team would request replies through the Anthropic Streaming API, have the front end handle incoming text chunks, display each one as it arrives, and save the full response. Because the benefit holds only in some cases, they should try it on their own troubleshooting conversations.